**Error code reference: `unknown_tag_key` (`400`)**

With `unknown_tag_key`, the Claude Admin API reports that a name in the request's `tags` isn't among your organization's tag keys. Tag keys are the names defined for project tags (beta) in claude.ai's settings. The code appears in `error.details.error_code`, and it doesn't identify which name failed. To fix the request, list your tag keys and use each `key` exactly as it's returned.